Two sisters run a plant-care subscription app with no other employees, and they wonder how a team so small could cover engineering, operations and planning as customers multiply. Anthropic's Founder's Playbook, a guide to building an AI-native startup, answers that at the Launch stage all three forms of Claude are in full use, and each produces outputs that become inputs for the other two.

The guide assigns each a role. Claude Code builds the product, Claude Cowork builds the company around it, and Claude helps operationalize the product and organizational knowledge. One example it gives is running an architectural audit in Claude Code and feeding the findings to Claude to triage and sequence the fixes. Anthropic argues that the results compound, so a founder using all three gets more than the sum of their parts, and that this makes the ultra-lean startup model structurally possible.